Two token numbers deserve a look when the Claude API answers 400 `invalid_request_error`. One may be above what the model permits. The other, the extended thinking budget, may have reached or passed the first. This pair fails for that second reason:

```json
{"max_tokens": 2000, "thinking": {"type": "enabled", "budget_tokens": 3000}}
```

Some models, including Claude Opus 5.6 and Opus 4.7, reject this `thinking` form outright. Where it is accepted, keep `budget_tokens` strictly below `max_tokens`, and `max_tokens` within the model's limit.